A folder called `default` under `transcripts/flagged/` means the messages named no workspace. A folder such as `4da8b33b-8235-3151-ffb5-1e5cc2230505` is a workspace UUID, never the ID that begins with `wrkspc_`. In Enterprise Frontier Safeguards (beta), these folders appear in `transcripts[].object_key` of a Safety Case file, Anthropic's JSON request to investigate messages, and they locate each message's Transcript in the Case bucket. For the `wrkspc_` form, read the file's `workspace_id` field, which is `null` in the same situation that produces the `default` folder.